**How to delete a Managed Agents session on Amazon Bedrock with curl**

These steps use the Delete Session (Amazon Bedrock) endpoint of the Claude API beta. Deleting a session is permanent, so confirm the session ID before running the command.

1. Set the shell variables that the command reads: `AWS_REGION`, `SESSION_ID`, `AWS_ACCESS_KEY_ID`, `AWS_SECRET_ACCESS_KEY` and `AWS_SESSION_TOKEN`.
2. Build the URL on the regional Bedrock host. The region goes into the hostname and the session ID ends the path: `https://bedrock.$AWS_REGION.amazonaws.com/anthropic/v1/sessions/$SESSION_ID`. Send it with `-X DELETE`.
3. Add the Anthropic headers `anthropic-version: 2026-10-21` and `anthropic-beta: managed-agents-2026-04-01`.
4. Sign the request with AWS SigV4. In curl, `--aws-sigv4 "aws:amz:$AWS_REGION:bedrock"` turns on the signing, `--user` supplies the access key ID and secret access key separated by a colon, and the `x-amz-security-token` header carries the session token.

Put together, the command is:

```bash
curl https://bedrock.$AWS_REGION.amazonaws.com/anthropic/v1/sessions/$SESSION_ID \
    -X DELETE \
    -H 'anthropic-version: 2026-10-21' \
    -H 'anthropic-beta: managed-agents-2026-04-01' \
    --aws-sigv4 "aws:amz:$AWS_REGION:bedrock" \
    --user "$AWS_ACCESS_KEY_ID:$AWS_SECRET_ACCESS_KEY" \
    -H "x-amz-security-token: $AWS_SESSION_TOKEN"
```

Success is an HTTP 200 response with a small JSON body like this one:

```json
{
  "id": "sesn_011CZkZAtmR3yMPDzynEDxu7",
  "session_id": "sesn_011CZkZAtmR3yMPDzynEDxu7",
  "type": "session_deleted"
}
```

In this sample body, `id` and `session_id` hold the same value, which starts with `sesn_`. The `id` field is deprecated, so scripts should read `session_id`.